The `mcp-tunnel` Secret can hold a certificate authority (CA) that is already on a Claude Enterprise MCP tunnel. For that reason, don't delete the Secret or its namespace when a Helm install fails with a hook error. Read the setup Job's log and correct the error:

```bash
kubectl -n mcp-tunnel logs job/mcp-tunnel-setup
```

If the Job's pod never started, correct what this command names:

```bash
kubectl -n mcp-tunnel describe pod <pod>
```

Then run setup again.